`zoom-meeting-{VERSION}.min.js` is the script that loads Client View, the full-page mode of the Zoom Meeting SDK for Web, from the `source.zoom.us` CDN. In the Zoom plugin's Client View skill it comes last, after five vendor scripts for React, React DOM, Redux, Redux Thunk and Lodash, with `{VERSION}` as a placeholder in each URL:

```html
<script src="https://source.zoom.us/{VERSION}/lib/vendor/react.min.js"></script>
<script src="https://source.zoom.us/{VERSION}/lib/vendor/react-dom.min.js"></script>
<script src="https://source.zoom.us/{VERSION}/lib/vendor/redux.min.js"></script>
<script src="https://source.zoom.us/{VERSION}/lib/vendor/redux-thunk.min.js"></script>
<script src="https://source.zoom.us/{VERSION}/lib/vendor/lodash.min.js"></script>
<script src="https://source.zoom.us/zoom-meeting-{VERSION}.min.js"></script>
```